**Q: Am I right that a few small failed payments in one week can put the business pulse's failed-transaction check in the red, even if none of them is large?**

Yes. By default, the business-pulse skill in Anthropic's Small Business plugin flags failed transactions red in two cases: any single failed transaction over 1,000, or 3 or more failures in the week. The count rule has no amount attached, so three small failures qualify. Yellow applies to any failed transaction over 200. Those amounts are in the business's own currency, meaning 200 and 1,000 of whatever the business invoices in, with no conversion.